# Adapting the Helm CA fingerprint command to a custom install name

This walkthrough is for a Helm install of a Claude Enterprise MCP tunnel on release 3.0.0 or later that does not use your own server certificate. The goal is the fingerprint of the install's certificate authority (CA), which shows which CA under **Certificates** on the tunnel's page belongs to the install.

With the default name, the CA certificate sits base64-encoded under the key `ca.crt` in a Kubernetes secret called `mcp-tunnel`. The standard command reads it from there:

```bash
kubectl -n mcp-tunnel get secret mcp-tunnel -o jsonpath='{.data.ca\.crt}' | base64 -d |
  openssl x509 -noout -fingerprint -sha256 | cut -d= -f2 | tr -d : | tr A-F a-f
```

Suppose a second install uses the install name `tunnel-west`. The default name occurs in two places, once as the namespace after `-n` and once as the secret name after `get secret`. The install name replaces both:

```bash
kubectl -n tunnel-west get secret tunnel-west -o jsonpath='{.data.ca\.crt}' | base64 -d |
  openssl x509 -noout -fingerprint -sha256 | cut -d= -f2 | tr -d : | tr A-F a-f
```

Nothing else is edited. In particular, two details carry over exactly:

- The JSONPath expression stays `'{.data.ca\.crt}'`, with a backslash escaping the dot inside the key name `ca.crt`.
- The `base64 -d` stage stays between `kubectl` and `openssl x509`, so that OpenSSL receives the decoded certificate.

Installs managed with Argo CD or `kubectl apply` (including Kustomize) follow the Helm instructions wherever the tool has none of its own, so the same substitution applies to them.